**What to warn staff about before the switch**

An IT trainer at a logistics company is writing an announcement for colleagues whose Claude accounts will soon handle quick questions and multi-step work in one place. She wants to list what they may miss.

The change is the unified Claude experience, in which chat and Claude Cowork share one conversation. On her company's Team plan, as on Enterprise, it requires **Chat and Cowork unified** to be on; it is also available on Pro, Max, and Ultra. Five features differ:

- **Add from GitHub** isn't supported.
- **Branching** from an earlier point isn't available.
- **Incognito chats** work, but Claude can't create files or run code in them.
- **Search** covers chats and new conversations and excludes older Cowork tasks, which can be found by name in **Recents**, or in **Library** with the new look.
- **Dispatch** has been retired.